Alerting on median or 99th-percentile queue time in a Claude Code self-hosted environment (public beta, Team and Enterprise plans) needs the delay between a session entering the queue and the autoscaling orchestrator claiming it for spawn. That delay, taken from the queue-wait timestamp the control plane sends with each session's spawn request and excluding pre-warming spawns, fills the histogram `claude_code_self_hosted_orchestrator_session_queue_wait_seconds`. To view waits per spawn reason, `resumed` for example, Claude Code v2.1.328 and later also provide `claude_code_self_hosted_orchestrator_session_queue_wait_by_reason_seconds` with a `reason` label.